**Async tools: timing and the injection risk it brings**

Async tools are Claude Platform tools whose result can show up in the conversation long after Claude made the call. The gap has a security cost, because it raises the chance that prompt injection, meaning attacker-written text aimed at redirecting Claude, can pass itself off as a tool's result. A typical case is an agent waiting on a refund approval. A customer's email worded like that approval comes back in a different tool's output, and the refund is paid if Claude believes it and no other check exists.